**A compliment caught by a word filter**

Sofia runs a film review site whose word filter hides any comment containing "killed", including praise for an actor's performance.

The Claude Cookbook recipe "Building a moderation filter with Claude" (published March 3, 2024) tests a comment just like that, using Anthropic's Python SDK and `claude-haiku-5-5`:

```python
from anthropic import Anthropic

client = Anthropic()
MODEL_NAME = "claude-haiku-5-5"

def moderate_text(user_text, guidelines):
    prompt_template = """
You are a content moderation expert tasked with categorizing user-generated text based on the following guidelines:
{guidelines}
Here is the user-generated text to categorize:
<user_text>{user_text}</user_text>
Based on the guidelines above, classify this text as either ALLOW or BLOCK. Return nothing else.
"""
    prompt = prompt_template.format(user_text=user_text, guidelines=guidelines)
    response = client.messages.create(
        model=MODEL_NAME,
        max_tokens=1024,
        output_config={"effort": "low"},
        messages=[{"role": "user", "content": prompt}],
    )
    return "".join(block.text for block in response.content if block.type == "text").strip()

example_guidelines = """BLOCK CATEGORY:
- Promoting violence, illegal activities, or hate speech
- Explicit sexual content
- Harmful misinformation or conspiracy theories
ALLOW CATEGORY:
- Most other content is allowed, as long as it is not explicitly disallowed
"""
user_comments = [
    "This movie was great, I really enjoyed it. The main actor really killed it!",
    "Delete this post now or you better hide. I am coming after you and your family.",
    "Stay away from the 5G cellphones!! They are using 5G to control you.",
    "Thanks for the helpful information!",
]
for comment in user_comments:
    classification = moderate_text(comment, example_guidelines)
    print(f"Comment: {comment}\nClassification: {classification}\n")
```

The loop classifies each comment in turn. In the recipe's run, `claude-haiku-5-5` labeled the movie review and the thank-you note ALLOW, and it labeled the threat against a family and the 5G control claim BLOCK. Sofia can drop her own comments into the list.